Research, business data and everyday workflows are the areas where one Claude Academy course puts the 4D Framework and its loops to use. A small business owner looking for training that connects that framework to these three kinds of work will find it in AI Fluency for Small Businesses, which also tests those applications in its final quiz.